A cycling-tour company notices that its assistant compares two cities but only ever fetches data for the first. Omar, their contractor, finds that the MCP server reads just the first item of the model's reply.

The server uses Model Context Protocol sampling, requesting LLM generations through a client that declared `sampling.tools`. One sampling result can hold several `tool_use` blocks, meaning several requested tool calls, each with its own `id`:

```json
[
  {"type": "tool_use", "id": "call_abc123", "name": "get_weather", "input": {"city": "Paris"}},
  {"type": "tool_use", "id": "call_def456", "name": "get_weather", "input": {"city": "London"}}
]
```

Omar loops over the whole `content` array. Both calls share a name, so the `id` tells them apart, and each MUST be matched by a tool result. Sampling is deprecated as of protocol version `2026-07-28`; new implementations SHOULD NOT adopt it, and existing ones SHOULD migrate to LLM provider APIs directly.